**My personal API key covers our whole organization. How does the Claude API know which workspace a call from Ruby belongs to?**

You tell it with a header. When the Anthropic Ruby SDK authenticates with a personal API key that is scoped to the organization, the workspace ID has to go in the `anthropic-workspace-id` request header. The same rule covers service account keys with organization scope.

So the condition has two parts: the key is a personal or service account key, and its scope is the organization. If both apply to you, send the header.

API keys aren't the only way to authenticate, either. Workload Identity Federation is among the other authentication options.